Scores bunched at either extreme limit what an eval can show. At about 0% for every model, nothing is learned about relative capability, and the cause is more often than not a bug in the task or grader. At about 95% or higher for every strong model, the top systems cannot be told apart, so sweeping across models and settings separates them mainly by cost; that remains useful, though it should be stated beforehand. Anthropic's eval-audit-and-sweep skill, in the cwc-workshops repository, covers both cases in its audit checklist under the name "difficulty headroom."